**Q: Our practice is pretty niche. If none of Anthropic's legal plugins fits, can outside parties build for Claude, and has anyone done so?**

They can, and several have. Anthropic acknowledges that no single set of plugins can cover every legal practice, and it describes Claude's plugin and skill ecosystem as open protocols. Skills are reusable instructions that encode a team's playbooks and standards. By the time of the "Claude for the legal industry" release, early contributors including Box, Legal Quants, Lawve AI and Thomson Reuters had already shipped skills, plugins and style conventions of their own. Any partner can submit connectors and skills through the Directory. Builders can also explore community-maintained skills via Legal Quants and Lawvable.